"One subject per thread" is a rule in `ask-caisey.md`, the file in Anthropic's Claude for Financial Advisors plugin that governs questions put to CAISey, CAIS's assistant. A thread is a conversation in the advisor's CAISey history. Under the rule, Claude does not reuse a household's thread for a different subject: a question about another household goes in a new thread, and so does a question about a fund that names no client.